A developer prototyping a plant-care helper writes a tiny test: a one-line prompt, three short turns, `cache_control={"type": "ephemeral"}` in the Python call, and a new rule appended as a `role: "system"` message. Both cache counters come back as zero, and he suspects the appended rule broke caching.

The test is simply too small. Prompt caching in the Claude API requires the conversation to meet the minimum cacheable prompt length. Below that length, `cache_creation_input_tokens` and `cache_read_input_tokens` both stay at 0, even though the request opts in correctly. The mid-conversation system message, which adds an instruction inside `messages` and leaves earlier turns unchanged, is not the cause. To see caching work, he repeats the check with a conversation that has grown past the minimum length.